**Sending a function's answer back to the right call**

A student writing her first finance bot defined a `get_stock_price` client tool in the Claude API, asked "What's the S&P 500 at today?", and received a structured block instead of a price. She is unsure what to send next.

The block is the model's request to use her tool:

```json
{
  "type": "tool_use",
  "id": "toolu_01D7FLrfh4GYq7yT1ULFeyMV",
  "name": "get_stock_price",
  "input": {"ticker": "^GSPC"}
}
```

A client tool runs in her own code, so she calls her function with `{"ticker": "^GSPC"}`. She then returns the outcome in a subsequent `user` message as a `tool_result` block:

```json
{
  "type": "tool_result",
  "tool_use_id": "toolu_01D7FLrfh4GYq7yT1ULFeyMV",
  "content": "259.75 USD"
}
```

The `tool_use_id` repeats the `id` of the `tool_use` block, which ties the result to the call. The value itself goes in `content`.